**Choosing the Agent SDK option for hook definitions and skill restrictions**

To define hooks, list permitted HTTP hook URLs, or list environment variables for HTTP hook headers from an Agent SDK application, put `hooks`, `allowedHttpHookUrls` and `httpHookAllowedEnvVars` in the SDK `settings` option. Claude Code drops `hooks` and the populated lists if they arrive through `managedSettings`. Turning off skill shell execution is different: on TypeScript Agent SDK v0.3.309 or later, or Claude Code v2.1.309 or later, `managedSettings` accepts the key below, although administrator-deployed managed settings can cause it to be ignored when hosts are not allowed to add policy.

```json
{ "disableSkillShellExecution": true }
```